**Our admin controls plugins and hasn't made the Human Resources one available. I assume that means I can't build an offer package in Claude Cowork until they do?**

You don't have to wait. The Human Resources plugin is optional for this workflow. Its skills, such as `/draft-offer`, are a convenient starting point, but if your admin manages plugins and it isn't available yet, skip installing it. The offer-package prompt works without the plugin. Put your candidate summary, offer letter template, comp approval, and benefits one-pager in a folder, give Claude access to it in the Claude desktop app, and ask Claude Cowork to fill out the offer fields for your review, draft the candidate email, and build the HTML deck for the call.